Treating a Claude API reply as one string is a mistake in code that uses the Anthropic TypeScript SDK. The reply is made of content blocks, so the program walks through them and picks out the text ones:

```typescript
const client = new Anthropic();

const message = await client.messages.create({
  max_tokens: 1024,
  messages: [{ role: "user", content: "Name three rivers." }],
  model: "claude-opus-5-6"
});

for (const block of message.content) {
  if (block.type === "text") console.log(block.text);
}
```

The blocks live in `message.content`, and the comparison `block.type === "text"` comes before any access to `block.text`.